Which attachment lets an agent carry what it learned in one session into a later one? Claude Managed Agents (beta) attaches three sorts of things to a session under the term resources. Files and GitHub repositories are two of them. The third supplies persistent cross-session memory and is capped at 8 per session; it is the memory store, declared with `type: "memory_store"`.